# How to retrieve a deployment run from the Claude API with curl

This procedure fetches one deployment run, the record of a single deployment execution in Claude Managed Agents, from `api.anthropic.com`. The Get Deployment Run endpoint is in beta.

**1. Set the run identifier.** The endpoint has one path parameter, `deployment_run_id`. It is a string and serves as the run's unique identifier. Put it in the environment variable `DEPLOYMENT_RUN_ID`.

**2. Set your key.** The request authenticates with a bearer token, so store your API key in `ANTHROPIC_API_KEY`.

**3. Send the request.**

```bash
curl https://api.anthropic.com/v1/deployment_runs/$DEPLOYMENT_RUN_ID \
    -H 'anthropic-version: 2026-10-21' \
    -H 'anthropic-beta: managed-agents-2026-04-01' \
    -H "Authorization: Bearer $ANTHROPIC_API_KEY"
```

The two fixed headers use single quotes. The `Authorization` header uses double quotes so that the shell expands the variable.

**4. Check the headers against what the endpoint lists.** Get Deployment Run lists three headers and marks each as optional:

| Header | Type | Value in this request |
|---|---|---|
| `anthropic-version` | string | `2026-10-21` |
| `anthropic-beta` | array of AnthropicBeta values | `managed-agents-2026-04-01` |
| `anthropic-workspace-id` | string | not sent |

The version and beta values are easy to confuse because both contain a date. The version header carries the bare date `2026-10-21`, while the beta header carries the name `managed-agents-2026-04-01`. Anthropic's example requests for this endpoint send both values on every platform they cover. The example for the Claude API leaves out `anthropic-workspace-id`.